A minimum of 90% code coverage is the numeric testing target in one example prompt for a user-management API. Five other items accompany it: service functions all get unit tests, API endpoints all get integration tests, test data factories keep setup consistent, cases cover positive and negative outcomes, and scenarios exercise authentication and authorization. The list belongs to the sample Claude Code REST API prompt that Anthropic includes in its guide "Scaling agentic coding across your organization".